External mode is selected in the Helm chart for MCP tunnels on Claude Platform (research preview) with `setup.enabled: false`. It is the manual flow, labeled "Without programmatic access", and the setup component, the `setup` binary that would otherwise provision credentials, does not run. The work falls to you:

- Copy the tunnel token from the Claude Console.
- Generate a CA and server certificate, for example with `openssl`.
- Register the CA in the Console.
- Supply the token and certificate as secrets to the stack, meaning the proxy and cloudflared containers.